**Q: I got tagged on a pull request in a part of our repo I've never touched. Can Claude Code help me review it, and do I need to set anything up?**

Yes. The one prerequisite is an authenticated GitHub CLI, which you handle by running this a single time:

```
gh auth login
```

Then, inside Claude Code, type `/pr` followed by the pull request's URL, and ask your question on the next turn:

```
> /pr https://github.com/example/api/pull/4471
> is the error handling solid?
```

This works for both reviewing and summarizing a pull request, and it's particularly meant for your situation, where the code under review sits in an area you don't know well.